**Q: Am I right that there's nothing to compile in claude-for-legal? I want to add my own recurring watcher without setting up a toolchain.**

Yes. Anthropic's claude-for-legal repository has no build step, and everything in it is markdown and JSON.

A recurring watcher would be a scheduled agent. These sit under `<plugin>/agents/`, and each one is a markdown file with a cron-style schedule. The README invites teams to add their own for the watchers they need. One existing scheduled agent is registry-sync in the `legal-builder-hub` plugin, which periodically checks watched registries for updates.